**Reading raw JSON from Go SDK responses**

A call such as `client.Messages.New()` in the Anthropic Go SDK returns a response struct: a typed Go value whose fields describe the documented shape of the Claude API's reply. A reply may also carry undocumented properties. The SDK's route to these is to read the raw JSON as a string from that same struct, and it offers three levels of access.

The first level covers a property that the struct does not define. Such properties are found under `JSON.ExtraFields`, whose type is `map[string]respjson.Field`. You index the map by the property's name and call `Raw()` on the result.

The second level covers a property that the struct does define. Each one has an entry under `JSON`, and calling `Raw()` on the entry yields that property's JSON text.

The third level is the entire response, which `RawJSON()` returns when called directly on the struct.

```go
message, err := client.Messages.New(context.TODO(), anthropic.MessageNewParams{
	MaxTokens: 1024,
	Messages: []anthropic.MessageParam{
		anthropic.NewUserMessage(anthropic.NewTextBlock("What is a quaternion?")),
	},
	Model: anthropic.ModelClaudeOpus5_6,
})
if err != nil {
	panic(err)
}
fmt.Println(message.JSON.ExtraFields["my_field"].Raw()) // not defined by the struct
fmt.Println(message.JSON.ID.Raw())                      // defined by the struct
fmt.Println(message.RawJSON())                          // whole response
```

In this listing, `my_field` is a placeholder name. Notice that the two single-property reads go through `JSON` and finish with `Raw()`, whereas the whole-response read uses a differently named method.